The MCP connector on the Anthropic API, a beta feature announced on May 22, 2025 for use with Claude Opus 4 and Sonnet 4, triggers an automatic sequence when a request has Model Context Protocol (MCP) servers configured. According to Anthropic, Claude:

- connects to the specified MCP servers;
- retrieves the available tools;
- reasons about which tool to call and what arguments to pass;
- executes tool calls agentically until a sufficient result is achieved;
- manages authentication and error handling;
- returns the enhanced response with integrated data.